A marine ecologist keeps his sampling methods, site descriptions and grant aims in a dozen documents. When he asks Claude about one field site, he uploads whichever file he remembers, and he would prefer that Claude had the whole collection within reach and looked at what it needed.

The approach that fits is a folder with files that Claude can reference, which is meant for context that Claude should access selectively. The folder can live in any of three places: a Claude project, a connected third-party cloud drive, or a folder on his computer. If his documents already sit on a cloud drive, he can connect it. If they are on his laptop, a folder there works.

One difference matters when he chooses: Claude normally reads a file when the task needs it, but in a Claude project it can read all of the files in every chat.